**Where is the search index for chats?**

*Chat search in Claude Desktop on third-party (3P) must be backed by an index somewhere. Is it on a server or on the laptop? I'd like to know which file it is.*

There's no such file. Claude Desktop on 3P keeps no index of conversation content, neither server-side nor local. Every search scans the per-session files on the device on demand, whether you run it or Claude does. Each conversation's files stay in a directory of their own.

Claude's own searches of your other chats and tasks need version 19.56994.0 or later, and you or your administrator can turn them off. What Claude reads from another chat or task becomes part of the current conversation, which goes to your inference provider.